`CreateSkill` and `DeleteSkill` each authorize exactly one route on Claude Platform on AWS: `POST /v1/skills` and `DELETE /v1/skills/{id}`. Neither IAM action applies to individual skill versions, whose creation and deletion map to `UpdateSkill`. As a result, denying `aws-external-anthropic:Create*` does not stop a principal from adding a version. Closing every write route under `/v1/skills` requires denying `CreateSkill`, `UpdateSkill` and `DeleteSkill`.